**Plain illustrations in a storybook app**

Parents type a short scene into a children's storybook app, and Claude Opus 5.6 draws a matching illustration. The results are correct but sparse, and the developer wonders whether a long art-direction brief is needed.

A much shorter request is worth trying first. On visual tasks such as artifacts, webpages and 3D scenes, Claude Opus 5.6 stays simple unless asked for more, and in Anthropic's testing even a simple prompt made a large difference. Append this to the `user` message that requests the work:

```text
Make visuals look better.
```

Most visuals improved with that line, and illustrations and graphics gained the most. The polish has a cost. Output tokens went up by about 15–40 percent, and requests took considerably longer, so the app should plan for a longer wait while each picture is produced.